**My revoke call succeeded but `revoked_connection_ids` is `[]`. Did it fail? Is retrying dangerous?**

An empty list means the request found no connection to end. In Claude Platform OAuth Linked billing (beta), the response from `https://auth.claude.com/v1/oauth/revoke` reports in `revoked_connection_ids` the connections which that particular request ended. Usually `[]` has one of two causes: the connection was already over, or the ID you sent was unknown.

That behavior makes a revocation by `connection_id` safe to send again. Because an unknown ID also yields `[]`, don't read the empty list as proof. Check whether the customer is linked by calling `GET /v1/user_profiles/{id}` on the Claude API with your app's client ID in `oauth_app_id` and the `user-profiles-search-2026-08-30` beta header, then read `connection_status.type`.